During a code review, Kwame, a platform administrator at an online retailer, learns that several engineers habitually run Claude Code in `bypassPermissions` mode. Reminders in the team chat haven't changed anything, and he wants the mode unavailable across the company.

The fix belongs in Claude Code managed settings, the policy an organization deploys to every developer's machine. Setting `disableBypassPermissionsMode` to `"disable"` turns off `bypassPermissions` mode. The key sits inside the `permissions` object, not at the top level, and its value is a string:

```json
{
  "permissions": {
    "disableBypassPermissionsMode": "disable"
  }
}
```

Kwame saves this as `managed-settings.json` in the system directory on each machine. Claude Code applies managed settings above user, project, local, and `--settings` values, so an engineer can't restore the mode from a personal settings file.